**The `scope_id` parameter and download chips**

`scope_id` is the query parameter that the assistant-ui × Claude Managed Agents quickstart uses to list deliverables that the analyst writes to `/mnt/session/outputs/`, which are meant to come back as download chips:

```
files.list({ scope_id })
```

The parameter is newer than the rest of the API and is not enabled on every organization yet. Where it isn't, the call returns `400 unknown field scope_id`, `session-files.ts` catches the error, and only upload chips appear. The route and the membership check follow the documented shape, so download chips work once the parameter reaches the organization.